An IT admin named Kwame wants Claude to use a different Datadog API key in one Slack channel. He opens that channel's page in the Claude Tag settings and finds the Datadog row under **Connect new**, but he can't click it. His first guess is that the settings page is broken.

This is intended behavior in Claude Tag, which gives Claude its own credentials for team tools so it can act from Slack. A workspace or channel can normally get its own credential for a service Claude already uses, through the **Connect a different** *service* **credential** option. Some places don't allow that change, for example when a channel rule is what brings the service into the channel. In those cases the row is unavailable, and it states the reason. Kwame should read the explanation on the row to learn why the credential can't be changed at that place.